**Q: Any GPL library is automatically a serious finding in the ip-legal `/oss-review` skill, isn't it?**

A: No. The rating depends on how the software is deployed. The `/oss-review` skill in Anthropic's claude-for-legal ip-legal plugin gives 🟢 Low to copyleft in a deployment model that doesn't trigger it, and its example is a GPL library used internally only, with no redistribution. GPL in a distributed binary, by contrast, is rated 🔴 Critical. The skill establishes the deployment model (SaaS, distributed binary, internal only or embedded) before it classifies obligations. The other route to Low is a permissive license whose obligations are already satisfied.